**My SEP got accepted, so it's in the next MCP release as long as I finish before release day, right?**

Acceptance isn't enough, and release day is the wrong deadline. Under SEP-3398, accepted on 2026-10-14, the cutoff for a Model Context Protocol specification release is the soft freeze, which falls 2.5 months before release. At soft freeze, Core Maintainer review closes and the release scope is frozen to SEPs (MCP proposals) that are both Final and merged. A proposal bound for that release must have reached Final status and been merged by then; an unfinished one moves to a later cycle. The 2.5-month figure is a planning target, so check the cycle's published release calendar for the exact deadline.